**Q: Our contracts live in Ironclad and our books are in NetSuite. Can Claude work with both directly when extracting revenue recognition data?**

It can. For contract to ledger extraction in Claude Cowork (pulling ASC 606 fields from executed contracts into a rev-rec intake sheet), you add a connector for each tool you want Claude to use, and you control permissions and access. The Ironclad connector lets Claude read executed contracts straight from the contract lifecycle management system (CLM), including amendments and order forms. The NetSuite connector lets Claude populate the revenue recognition schedule and check what has already been booked for that customer. Each tool needs its own connector, so add both.